**Q: I set `web_tools.allowed_domains` to just two sites on our self-hosted Claude Managed Agents server. That keeps search queries from going anywhere else, correct?**

It doesn't. Domain lists, whether `web_tools.allowed_domains` or `web_tools.blocked_domains`, place no limit on search queries. Each query that an agent makes with `web_search` still goes to the search service that your inference provider uses, and it can carry text from the session with it. The lists limit what agents can read. If the queries themselves must stay under your control, the recommended approach is to give agents web access through your own MCP server instead of the `web_search` and `web_fetch` tools.